**Q: I've always assumed an MCP tool's output schema has to describe an object at the top level. My client rejects anything else. Is that right?**

No. In the `2026-07-28` revision of the Model Context Protocol (MCP), the root of a tool's `outputSchema` may be any JSON Schema, not just an object. The `outputSchema` describes the `structuredContent` that a tool returns, and a schema with an array at its root is valid. A client that insists on an object root would turn away legitimate tools.

Protocol negotiation matters here. A server cannot offer an array-rooted `outputSchema` under the legacy `initialize` handshake. A Rust client built on rmcp therefore needs `serve_with_lifecycle` with `ClientLifecycleMode::Auto`, because `serve` alone performs only the legacy handshake. The Rust client in the MCP tutorial compiles each declared schema with the `jsonschema` crate's `Validator::new`.